Fast mode gives faster output on the Claude API at a higher cost. As a latency lever for long visible output it sits in the second step, alongside model selection (changing the model). The first step shortens what gets written, through an output shape, structured outputs and no commentary between tool calls. Fast mode and a model change are considered after those.